**I thought I remembered the Meeting.ai connector having contacts, drive and workspace tools on top of the meeting ones. Is that true?**

It is. Apart from its meeting tools, the Meeting.ai connector for Claude has seven others, spread over three name prefixes. For contacts, it provides `contacts_search` and `contacts_update`. The drive tools number three: `drive_rename`, `drive_search` and `drive_tag`. Workspaces are covered by `workspace_list` and `workspace_set_active`. All seven appear in the tool list on Meeting.ai's Claude marketplace page next to the ten tools whose names begin with `meetings_`, which brings the connector to 17 tools overall.